**Q: I'm new to Claude plugins and just came across the Domino's India one in the marketplace. Is it only a menu viewer, or can it do more than that?**

It covers more than viewing the menu. According to its Claude marketplace listing, the Domino's India plugin lets you browse the latest menu, customise your meal how you like it, unlock offers and place orders. Those abilities line up with several of its tools, the named actions the plugin gives Claude: `browse-menu`, `get-applicable-promos` and `place-order` are among them. Two conditions apply. The plugin is for India only, and transactional steps such as placing an order need a session authenticated with an OTP (one-time password).